Federal civilian agencies and defense organizations work under strict regulatory compliance requirements. To let them use Claude within those requirements, Anthropic announced on April 2, 2025 that its models had authorization for two kinds of workload: FedRAMP High (under the Federal Risk and Authorization Management Program) and Department of Defense Impact Level 2, or IL2. The route covered by that announcement was Vertex AI, Google Cloud's platform.